**Q: As a chart reviewer, I mostly care that the value is right. Why does clinical-note-extract treat a correct-looking value as a failure when it has no citation?**

A value without a citation cannot be checked quickly. The skill's `failure-modes.md` catalog, in Anthropic's anthropics/healthcare repository, lists uncitable values as failure mode 8: a correct-looking value with no source span, which is the verbatim passage of the note that the value came from. Without that span, the reviewer cannot verify the value except by re-reading the whole note, and the catalog says this defeats the purpose. The clinical-note-extract skill prevents it with Rule 5, cite every value, so each extracted value is returned together with its span.